A computer science instructor, Dr. Osei, is preparing a lesson on reading unfamiliar code with an assistant. He wants to give students the exact names of what they will see when Claude is connected to an indexed repository.

The Graphify plugin for Claude lists 24 tools on its Claude Marketplace page. Fifteen of them are:

```
graphify_find
graphify_find_seeds
graphify_node
graphify_callers
graphify_callees
graphify_references
graphify_imports_exports
graphify_file_neighbors
graphify_expand
graphify_rank_files
graphify_trace
graphify_render_subgraph
graph_stats
query_graph
shortest_path
```

Most of these names begin with the prefix `graphify_`, while `graph_stats`, `query_graph` and `shortest_path` do not. The plugin is described as letting Claude find symbol definitions, inspect callers and callees, trace paths and locate related files. His students would each need a Graphify account and access to an indexed workspace.